**An email says a vendor changed their payment details. Does the Small Business plugin hide that the way it hides one-time passwords?**

No, it does the opposite. The Gmail inbox traps guide in Anthropic's Small Business plugin treats a payment-detail change email as the wire-fraud case, which the `inbox-manager` skill handles separately. Such an email is to be surfaced loudly and left undrafted, not suppressed. The guide explains the contrast by who needs to see each message: the owner must see a fraudulent wire request, while a one-time password (OTP) should be seen by nobody except the owner. It describes the two treatments as "Loud versus silent, both deliberate."